A customer support manager wants a warning when a Zoom call with a customer turns sour, without being pinged over every uncertain reading.

The sentiment analysis example in the Zoom plugin's AI Integration guide, from Anthropic's knowledge-work-plugins repository, fits that goal. Its `analyzeSentiment` function sends a transcript segment to OpenAI's `gpt-4` with `response_format: { type: 'json_object' }`. The system prompt asks for JSON holding a sentiment (positive, negative or neutral), a confidence from 0 to 1, and emotions.

A `SentimentTracker` class keeps a history in which each entry has a timestamp, the text and the result. It raises an alert only when two conditions both hold:

```javascript
if (sentiment.sentiment === 'negative' && sentiment.confidence > 0.8) {
  this.emit('alert', { type: 'negative_sentiment', data: sentiment });
}
```

A negative reading with confidence of 0.8 or lower is recorded in the history but triggers no `negative_sentiment` alert.